With exams close, Kofi rations his messages on Claude's Free plan. He has avoided the page that summarizes his month, assuming that looking at it would eat into his allowance.

He can look freely. Viewing Claude's monthly recap (Reflect), available on Free, Pro, Max and Ultra plans when memory is on, doesn't count toward a plan's usage limits. On the web or Claude Desktop it is under **Settings > Wellbeing**, through "View" under **Reflect** (**Settings > Reflect** in the older Settings layout).

The recap page also offers suggestions drawn from his activity, and these are the exception to watch. If Kofi starts a conversation from a suggestion on the page, that conversation counts toward his usage like any other chat.